Greg inherited admin duties for a publishing company's Claude Console account, which is on prepaid billing. His predecessor had agreed to share the developers' Claude Code sessions with Anthropic, and leadership now wants that ended. Greg was about to draft an email asking someone to switch it off.

As an admin authorized by his organization to enter into agreements, he can do it himself. The sharing is the Development Partner Program, Anthropic's optional program for using Claude Code sessions to improve its services and train models. To opt out in Claude Console:

1. Open Settings > Privacy controls.
2. Locate the Development Partner Program section.
3. Click "Leave."

When he reports back, Greg should mention that data shared before opting out is still retained for up to two years.